A scuba equipment retailer listed thirty things its future assistants should handle, from comparing regulators to planning a clearance sale. The developer needs a sensible way to group them.

Claude for commerce, the open-source blueprint for commerce agents on Claude, sorts this work into five skills per agent. The shopping agent loads its skills on demand, and they cover:

- search and discovery
- purchase research
- planning toward a goal
- customer care
- memory and personalization

The merchant agent, built for the people running the store, has five more:

- performance insights
- inventory and operations
- catalog and listings
- pricing and promotions
- marketing campaigns

Comparing regulators falls under purchase research on the shopping side, while the clearance sale belongs to pricing and promotions on the merchant side. The developer forks the blueprint and adapts these groupings, since it is a reference implementation.